**Decision guide: will Claude Code background a long MCP call?**

On Nov 6, 2026, Anthropic released MCP tasks for Claude Code in public beta, so that Claude Code can go on working while an MCP server is busy with a long job. An MCP task is a tool call that the server runs as a task. The questions below reflect the conditions stated at that announcement.

**Where is Claude Code running?** The beta covered the Claude Code terminal. As of Nov 6, 2026, neither VS Code nor the desktop app had MCP tasks yet.

**Does the MCP server support tasks?** The feature required a server with task support. Backgrounding starts when the server runs the call as a task.

**Which protocol revision is the server connected on?** The required revision was 2026-07-28.

**Should Claude wait for the result?** When the conditions above are met, a task goes to the background and Claude continues with other work. A user who would rather have Claude wait for the task can set `CLAUDE_CODE_DISABLE_MCP_TASK_BACKGROUND`, which makes Claude wait instead of backgrounding the task.

| Situation at the Nov 6, 2026 beta | Outcome |
|---|---|
| Terminal, server supports tasks, revision 2026-07-28 | Task moves to the background |
| Same, with `CLAUDE_CODE_DISABLE_MCP_TASK_BACKGROUND` set | Claude waits |
| VS Code or desktop app | MCP tasks not available yet |